**Extending an AI use policy from chat to developers**

An AI use policy should reach the people who write code as well as the people who chat with Claude. For an organization on a Claude Team or Enterprise plan, the way to get that coverage is to have developers use the organization's account when they sign in to Claude Code. If the IT team wants to restrict logins to the organization instead of only asking for it, the tool for that is Claude Code managed settings.